**How do I know I'm done with the habit review lesson in Introduction to Claude Tag?**

Two things should be true after you practice it. You have answered the team-habits checklist for one channel, and you have posted the message to Claude that gets the first gap started. A gap is a habit that your team doesn't yet practice with Claude in that channel, meaning a row you answered "no".

That is the intended result of this lesson in the Claude Academy course. It doesn't require ticking every habit, and it covers one channel only, ideally the one where your team hands Claude the most work. The checklist builds the message for you once every row has an answer, and you post it in that channel.